**Which columns do I join on to label cost rows with project names, and can I count on every row getting a label?**

Join the report's `claude_project_id` to the lookup's `project_id`, then take `project_name` from the matching entry. The report comes from the Usage and Cost Analytics API, grouped by project (beta, for Claude Enterprise organizations with access to project tags). The lookup is the response from Get Chat Project Usage or Get Project Usage in the Claude Enterprise Analytics API.

For example, a row whose `claude_project_id` is `claude_proj_01KGp4eZNug9ri4kE35RSppq` gets the `project_name` of the Get Chat Project Usage entry with that same `project_id`.

Don't count on a label for every row. Either endpoint can leave a project without a name, so give your join a fallback, such as displaying the ID.